A publisher's budget tracker shows September's Claude costs per book project. One row has an ID beginning with `claude_proj_`, yet the name lookup for September doesn't include it. The editors last chatted in that project in spring.

The tracker pairs a project report from the Usage and Cost Analytics API (beta, header `analytics-usage-cost-2026-08-24`) with Get Chat Project Usage, the call to check for `claude_proj_` names. That call omits any project without chat activity between `starting_date` and `ending_date`. A September-only range therefore skips this book.

Widening the range can bring the name back, provided that the project had chat activity in the added period. January 1, 2026 is the earliest start allowed. The tracker can use a wide range for names while keeping the cost report on September. In the Go SDK, the parameters are `StartingDate` and `EndingDate`.